Users of Noor's scheduling app can link or unlink their calendar at any moment, even while the assistant is working. The assistant should be able to look for free time only while the calendar is linked.

The Anthropic Python SDK tool runner, which calls her `@beta_tool` functions in a loop, can change its tools during a run under the `inline-tools-2026-09-15` beta. Noor passes the beta herself, because the runner doesn't add it. Inside the loop she calls `add_tools()` when the capability appears and `remove_tools()` when it goes away, the latter with the tool or its name:

```py
runner = client.beta.messages.tool_runner(
    max_tokens=1024,
    model="claude-sonnet-5-6",
    betas=["inline-tools-2026-09-15"],
    tools=[get_time],
    messages=[{"role": "user", "content": "Find a slot for a 30 minute call with Sam next week."}],
)
for message in runner:
    if calendar.just_connected():
        runner.add_tools(find_free_slots)
    if calendar.just_disconnected():
        runner.remove_tools(find_free_slots)  # or by name: "find_free_slots"
```